A workplace tools administrator knows the sales staff pull Google Drive documents into Claude all day, yet the file-transfer columns in her usage report barely move for them.

Those columns are `connector_file_download_count` and `connector_file_upload_count` from `GET /v1/organizations/analytics/users`, available on a Claude Enterprise plan with an API key that has the `read:analytics` scope. The first counts a user's completed connector file downloads into any product; the second counts completed connector file uploads from any product.

File content that a connector takes or returns inside a tool call is excluded, and that rule leaves out the Google Drive, Gmail and Microsoft 365 connectors. Her sales team's Drive activity therefore never appears in these fields. A transfer is also not reported if it happened on a day when the user had no other activity. Counting starts at 2026-12-14.